# How to turn on PR Steward for Renovate's pull requests

PR Steward is a Claude Code feature that pushes commits to pull requests to address review feedback and attempts to fix failing checks. It can also work on pull requests that a bot such as `renovate[bot]` opens, provided the repository is on github.com. Add branch rules, turn on PR Steward and add the repository first, and list a bot only if you trust its pull requests as much as those of a teammate with write access. Steps 2 and 3 need the Owner role or the Claude Ship Admin permission.

**1. List the bot.** On the default branch, create `.claude/skills/steward/SKILL.md` if it's missing, with front matter starting on the first line. A file that already has front matter needs only the `steward:` block. Write each bot as `bot:` plus its login without `[bot]`.

```markdown
---
name: steward
description: House rules for PR Steward in this repository
user-invocable: false
disable-model-invocation: true
steward:
  bot_authors: ["bot:renovate"]
  max_usd_per_pr: 10
---
```

Here `max_usd_per_pr` sets the spending limit for each of the bot's pull requests.

**2. Set the Steward option.** Open **Organization settings > Claude Ship**, click **Edit** beside the repository, and choose **On** or **On (including drafts)**. Either choice also makes PR Steward start by itself on people's eligible pull requests.

**3. Check Runs for.** This setting sits under the **Steward** switch on the **Claude Ship** page. When it's **Listed users only**, add `renovate[bot]` to the listed users.

**4. Test.** If the `steward:` block is new, wait up to an hour after it reaches the default branch. Pick an open Renovate pull request that isn't a draft and has auto-merge off, then comment `@claude steward` from an account with write access. Expect the `claude-pr-steward-watching` label and a comment headed **Claude PR Steward**.